An independent bookstore chain's developer is adding `list`, `show`, `edit` and `remove` commands to a small command-line tool for the website rules that Claude follows. Out of habit, she reaches for `PATCH` on the edit command.

Updates use `POST` instead. The rules are a Bundle's domain entries in the Claude Tag API (beta, Claude Enterprise organizations only), and every URL begins with `https://api.anthropic.com/v1/organizations/claude_tag/bundles/{bundle_id}`.

| Command | Request | Result |
| --- | --- | --- |
| `list` | `GET /domains` | A paginated list of the Bundle's entries |
| `show` | `GET /domains/{domain_id}` | One entry |
| `edit` | `POST /domains/{domain_id}` | The updated entry |
| `remove` | `DELETE /domains/{domain_id}` | The deleted entry's ID in `bundle_domain_id` |

Because the list is paginated, `list` has to handle more than one page. Each call needs an Enterprise Admin API key and the Claude Tag API headers.